After combining ad spending and order data in a single chart, the owner of an online tea shop sees revenue that looks doubled. Several days have vanished from the table as well. Each data set looks right when viewed alone.

What she built is a blend, a combination of several data sources in Google Data Studio (formerly Looker Studio). The plugin Data Studio Skills - Automations.app, listed in the Claude marketplace, includes a skill for these two symptoms: `data-studio-blend-and-join` diagnoses duplicate totals and missing rows in Data Studio blends. It works by matching four things across the sources: the grain (what one row stands for), the keys (the fields on which rows are joined), the join type, and the filters. Her inflated revenue is a duplicate total and her absent days are missing rows, so she selects "Add to Claude" on the plugin's page and uses that skill.